A research software lead at a university institute is filling in a list of the tools his group uses, with the license for each. He reaches Anthropic's Bio-Research plugin and wonders if one entry covers the whole package.

It doesn't, because the plugin's two kinds of components come under different terms. The skills, which are its five analysis workflows such as Single-Cell RNA QC and Nextflow Pipelines, are licensed under Apache 2.0. The MCP servers, which are its data sources and tools, are provided by their respective authors, and each server's own documentation gives its terms.

He can record Apache 2.0 for the skills. For every server his group uses, such as those from BioRender, Owkin or OpenTargets, he reads that individual server's documentation.